Before letting an agent run commands on her studio's build setup, game producer Aiko asks her programmer whether a person can be made to confirm actions first, or whether everything simply goes ahead. In Anthropic's beta Managed Agents API, that choice lives in `permission_policy`, an optional field of `BetaManagedAgentsAgentToolsetDefaultConfigParams`, the object holding default settings for all tools in a toolset.

The field is the default permission policy for tools. It controls whether tool calls are auto-approved or require confirmation. Its value is one of three policy types, or null:

- `BetaManagedAgentsAlwaysAllowPolicy`
- `BetaManagedAgentsAlwaysAskPolicy`
- `BetaManagedAgentsAutoPolicy`

Aiko's programmer picks one of these three and places it in `permission_policy`, and it then serves as the default across the toolset.